**`404` in the Claude Tag API: missing or not yours**

`404` is the Claude Tag API's answer both for a Slack channel or workspace that doesn't exist and for one that your organization doesn't own, so it can't serve as evidence of nonexistence. In a lookup by Slack ID, made through List Slack Workspaces or List Slack Channels, it means that the workspace isn't yours or is one of the Slack Enterprise Grid workspaces that aren't set up in Claude Tag. The API is a beta available only to Claude Enterprise organizations.